**Our runbook says to copy retirement dates from Anthropic's Claude API schedule into the team calendar. All our traffic goes through Google-managed Claude, though. Does the runbook hold up?**

Change the runbook. For models served by Claude Models on Google Cloud (Google managed), Google sets the lifecycle dates, and they can differ from the Claude API schedule. A date copied from that schedule may not be the one that applies to your traffic.

Take each model's current retirement date from Google Cloud's "Anthropic Claude models on Agent Platform" page. Anthropic's Model deprecations page is still useful for one thing: it explains what the Deprecated and Retired statuses mean, which matters if you call a deprecated model such as Claude Sonnet 4 (`claude-sonnet-4@20250514`).